**Get Google-Managed Project Data Controls (Claude API, beta)**

Get Google-Managed Project Data Controls is a beta endpoint of the Claude API. It returns a Google Cloud project's encryption keys and storage buckets for Claude on Google Cloud's Agent Platform, along with each region's status. The calling organization must have proved that it owns the project, and requests must carry the beta value `google-managed-data-controls-2026-09-01`.

```http
GET /v1/organizations/providers/google/projects/{project_number}/data_controls
anthropic-beta: google-managed-data-controls-2026-09-01
```